# Timeline: how a repository marketplace's sync attributes change

Each plugin marketplace returned by the `anthropic_beta_plugin_marketplaces` data source in the Anthropic Terraform provider has the read-only attributes `created_at`, `default_installation_preference`, `id`, `last_sync_ended_at`, `last_sync_read_sha`, `name`, `owner`, `source` and `sync_status`. This illustrative sequence follows one marketplace that is synchronized from a Git repository.

**Creation.** The marketplace has an `id` beginning `marketplace_`, an RFC 3339 `created_at`, and a `name` that stays fixed for its lifetime. With no synchronization attempted, `sync_status` and `last_sync_read_sha` are null. `last_sync_ended_at` already has a value, which is the time the marketplace was created.

**An attempt ends in `success`.** `sync_status` reports that outcome, `last_sync_ended_at` holds the RFC 3339 time the attempt finished, and `last_sync_read_sha` holds the commit it read.

**A later attempt ends in `failed_auth` or `failed_transient`.** `last_sync_ended_at` moves forward, because it tracks the most recent finished attempt whatever the outcome. `last_sync_read_sha` keeps the earlier commit.

**Another attempt reads a new commit, and the content is not accepted.** `last_sync_read_sha` still changes to the new commit, since it records what the last attempt to reach the repository read. `sync_status` is the attribute to check for the outcome.

Besides the three outcomes named above, `sync_status` can be `in_progress`, `failed_content` or `failed_limits`, and a value that the API does not yet name is returned as stored. None of this sequence applies to a `manual` marketplace, whose Plugins are uploaded. Its `sync_status` is always null, and `last_sync_ended_at` and `last_sync_read_sha` are null for any marketplace not synchronized from a repository.